After a small trial succeeds in one department, a nonprofit's operations manager wonders whether she will need an internal campaign to get other departments interested.

At the International Rescue Committee (IRC), interest arrived through conversation among staff. The IRC's pilot in Burkina Faso used Claude to turn inconsistent frontline health data into offline HTML dashboards. Kristy Crabtree, the IRC's Global Lead of Technology for Programs, said in a Q&A with Anthropic that both the nutrition team and the economic recovery team wanted to do the same thing, "just from word of mouth." She summed it up by saying, "This is trying to scale on its own." Crabtree added that this kind of organic spread is desirable but brings up new governance questions, which the IRC is addressing centrally and within its local programs.